A partner reviewing an idea or deal ahead of committee can begin with a list of everything missing, thin or unsupported in the associate's diligence file. Claude produces that list by comparing the file with two references: the firm's checklist and past deals. In its guide "The AI Investment Firm," Anthropic titles this use case "Checking diligence files for completeness."